**Reference answers that lose points**

Feeding an eval its own reference answers ought to yield a score close to perfect. When those answers go through the whole pipeline of a Claude API eval and many of them fail, the defect sits in the harness or in the grader. This test is called an oracle run, and a variant expected to score near 100% can serve in place of the reference answers. Do it ahead of the first full pass, paired with a null baseline run that sends deliberately bad output down the same path.